**`Error: Workspace not trusted`**

`Error: Workspace not trusted` is the message that Claude Code's `claude ultrareview` subcommand exits with when the folder isn't trusted and it has no way to ask you about it. Normally the subcommand, which starts a research preview cloud code review called ultrareview, would prompt `Trust <folder>? [y/N]`. In a CI job, or when output is sent to a file, it can't ask, so it stops with this error. The exit code for an untrusted folder is 1.